**When a requirement is hard to put into words**

Some requirements for Claude's output resist description: the handling of sarcasm in a tweet, for instance, or the exact shape of a detailed report. Spelling out each nuance in instructions is one route, but demonstrating the result directly makes the prompt more reliable and helps Claude grasp what is wanted. The demonstration takes the form of a sample input followed by its ideal output. This show-rather-than-tell method is the use of examples, known as one-shot or multi-shot prompting.